**Demo script: a first MCP tunnel route, narrated**

*Audience: engineers with research-preview access to MCP tunnels on Claude Platform. Tooling: Anthropic's Helm chart, version 2.1.0.*

**Scene 1.** "We have no MCP server yet, so we'll run the `hello-mcp` sample. The namespace comes first."

```bash
kubectl create namespace mcp-tunnel --dry-run=client -o yaml | kubectl apply -f -
```

**Scene 2.** "Three manifests go in through `kubectl -n mcp-tunnel apply -f -`: a ConfigMap called `hello-mcp-src`, a one-replica Deployment and a Service on port 9000. The ConfigMap carries this Python file."

```python
from mcp.server import MCPServer

mcp = MCPServer("hello-server")


@mcp.tool()
def hello(name: str = "world") -> str:
    """Say hello to someone."""
    return f"Hello, {name}!"


if __name__ == "__main__":
    mcp.run(transport="streamable-http", host="0.0.0.0", port=9000, stateless_http=True)
```

"The container is `python:3.13-slim`. It mounts `hello_server.py` under `/app` and installs the `mcp` package when it starts. One tool, `hello`, is all that it offers."

**Scene 3.** "The chart installs the whole tunnel stack as one Deployment. We start from its defaults."

```bash
helm show values \
  oci://us-docker.pkg.dev/anthropic-public-registry/charts/mcp-tunnel \
  --version 2.1.0 > values.yaml
```

**Scene 4.** "A route maps a name to an upstream server's URL, and the name becomes the subdomain that Claude uses."

```yaml
gateway:
  config:
    routes:
      echo: http://hello-mcp:9000
```

"Once the chart is installed, Claude reaches the sample at `echo.<your-tunnel-domain>`."

*Presenter's note:* `hello-mcp` is an in-cluster Service. Some managed Kubernetes distributions allocate the Service CIDR outside the standard private ranges, and on those clusters upstream IP validation may call for `gateway.config.upstream.allowed_ips`. Check this before presenting.